How does a client know when to open an empty message bubble for a reply that is on its way? With previews enabled on a Claude Managed Agents (beta) stream, an announcement arrives at the moment the previewed event starts, and it states both what kind of event is coming and which `id` it has. A reply would be announced as follows:

```json
{"type": "event_start", "event": {"type": "agent.message", "id": "sevt_01abc..."}}
```

That announcement is the `event_start` event.